# Design note: how hook output reaches Claude in Claude Code

Hooks are one of the extension points of Claude Code, and a hook can return text for Claude to read. This note records the delivery path and the timing that a hook author should design around.

**Delivery.** Text that a hook returns as `additionalContext` arrives as a system reminder. A system reminder is a message added to the conversation by Claude Code in its role as harness, the layer of tools, context management and execution environment around the model. Users never send these messages. Claude Code inserts them while the session runs, for instance at session start or when a hook returns text, and Claude reads them alongside the user's messages.

**Shared channel.** Hook text has company. CLAUDE.md files, output style instructions, the list of available skills, commit and pull request attribution lines, and notes that a previously edited file has changed on disk are delivered as system reminders too.

**Inspecting logs.** Tooling that searches logged API requests for hook text has to handle two layouts. One is a user message containing the wrapped reminder:

```
<system-reminder>
...
</system-reminder>
```

The other, used on some models, is a standalone message whose role is `system`.

**Timing of Stop hooks.** A Stop hook fires at the end of each turn. A turn is one whole response, running from the moment the user sends a message until Claude finishes responding, however many tool calls that takes. A turn with twelve tool calls still has one end, and a session of many turns has many.